Removing a membership, deleting a workspace and archiving a service account are the three events that can invalidate a pagination cursor while a client walks through a service account's workspaces in the Claude API. Each one can leave the cursor with no active membership to match, so the request fails with a 400 invalid-request error until the client begins again at page one. The affected value is the `page` cursor of the beta List Workspaces For Service Account endpoint, `GET /v1/organizations/service_accounts/{service_account_id}/workspaces`.